**A prompt library that survives the move to a new model**

An engineering group with dozens of prompts tuned on Claude Sonnet 4.6 can carry them to the newer Sonnet model without redrafting them first, because those prompts already produce good results there. If the group builds code assistants or agents, its work also falls in the two areas named as particular strengths, coding and agentic tasks. The model with this compatibility and these strengths is Claude Sonnet 5.